**Preparing for a hiring wave when sign-in is automated**

Amara is the Primary Owner of her consultancy's Claude organization, which provisions people through single sign-on (SSO). Thirty graduates start next month. She wants all of them to get in, and she wants the two team leads among them to arrive with a different role and seat than the rest.

Automation doesn't remove the need for seats. Whether the organization uses just-in-time (JIT) provisioning, which creates accounts at first login, or SCIM directory sync (Enterprise plan only), an Owner or Primary Owner must ensure seats are available before new users can be provisioned. Anthropic recommends monitoring seat usage and adding seats proactively to keep access uninterrupted, so Amara checks her count before the start date.

For the team leads, she can enable group mappings, which work with JIT or SCIM and provision users directly to a specific role and seat tier.